# Triage Guide: Whose Bug Is This Thinking Failure?

When the Claude API drops a replayed `thinking` block or returns a 400 under preserved thinking, the diagnosis header gives a `pattern` and a `kind`. Four diagnoses are easy to send to the wrong owner. Compare the two requests with the diff script `prefix_diff.py`, then route the ticket as follows.

**To the owner of context trimming:** pattern `unknown` with kind `blocks_removed` or `blocks_replaced`. The word `unknown` does not clear the application. Either the history was shortened in a manner with no more specific label, or multiple edits landed together. The attribution lines of the diff identify the cause, and the fix is the one for truncation or compaction.

**To the owner of thinking-block handling:** a header such as `kind=predecessor_missing; pattern=not_applicable`, or the kind `predecessor_reordered`. This is the chain check. The rest of the prefix is intact, but one thinking block was removed from the middle or moved. The replayed blocks must form a contiguous window of the original sequence, so removal is allowed from the front or the back only. A strip that cannot be avoided has to be deterministic and recorded, so that every later request repeats it exactly.

**To the owner of session storage:** pattern `foreign_prefix` with kind `unrelated`. A block from another conversation was replayed, so no pair diff exists. Examine session keys and multiplexed stores. This label appears on long conversations. A short conversation with the same fault reports an ordinary `multiple` / `system_and_tools_changed`.

**To Anthropic:** a drop or 400 with no pattern at all, where the diff shows no change and the digests match. The harness is not at fault, and the request id should be reported.